Progress updates, the notes that Claude writes in thinking blocks between tool calls, are not guaranteed at every step. On supported models such as Claude Opus 5.5, Claude may omit an update, or it may put a brief remark in a text block. An app using the beta Messages API setting `thinking.display` at `"updates"` needs to cope with both. This Python loop does:

```python
for block in response.content:
    match block.type:
        case "thinking" if block.thinking:
            print(f"Update: {block.thinking}")
        case "text":
            print(block.text)
```